The Anthropic organization ID is what binds a customer-managed encryption key (CMEK) to your organization. You place it on the key itself, and the location varies by key management service (KMS): a key policy condition, a label, or a tag. Anthropic checks for it when you click **Verify**, or **Add** on Claude Enterprise, and a key lacking the ID does not pass. Claude Platform on AWS is the exception, as its key policy names your AWS account instead.